**Shortening thinking on long prose and code requests**

Much shorter thinking from Claude Fable 5.1 at `xhigh` or `max` effort, on prose and code requests, comes from telling the model how its token limit works. Say that reasoning and reply together count toward about the request's actual `max_tokens` figure (64,000, for instance), and that writing the whole output as reasoning and again as a reply doubles the turn without improving it. Ask it to use reasoning to grasp the request, check the inputs and decide the structure. Append this note to the end of the user message.